**Surely setup validates my CA, so why disable it?**

*Our Claude Enterprise MCP tunnel stack runs on Argo CD with our own CA. Leaving setup enabled on every sync seems harmless, as it would reject a bad CA or domain.*

It can't reject them. The setup component has no way to check your CA or domain against the tunnel. If it runs after someone changes the CA's Secret or `tunnel.domain`, running pods can receive a certificate that the tunnel doesn't trust.

After the first sync, put this in your chart values and sync again:

```yaml
setup:
  skip: true
```

Later full syncs then leave setup out. Switch it to `false` for a single full sync only for a new CA, a new cluster, loss of the Secret that setup created, or a new tunnel ID or domain.